Kwame teaches an evening course in web video and is preparing a lesson on converting files for delivery through Cloudinary. He is wary of handing students option names recalled from memory, and he wants the answers he gets in Claude to rest on what Cloudinary currently publishes.

The Cloudinary plugin for Claude includes a documentation skill that fetches live Cloudinary docs. According to the plugin's listing on claude.com, this keeps responses accurate and backed by official references; that assurance is the listing's own claim.

Once the plugin is installed and his Cloudinary account is connected through OAuth authorization, Kwame asks for the topic in everyday language. The listing includes an example request that matches his lesson: "Show me the Cloudinary docs for video transcoding options".